**How does the agent in the email-agent demo actually set up a "watch for X" rule? Do I need to register it somewhere?**

No manual registration is needed. In the email-agent demo of the anthropics/claude-agent-sdk-demos repository, text added to the agent's system prompt tells it that it can create event listeners, which are scripts that monitor for specific conditions such as an incoming email. The agent follows three steps. It uses the Write tool to create a TypeScript file in `agent/custom_scripts/listeners/`. That file exports a `config` object describing the listener and a `handler` function that runs when the listener is triggered. The listener then activates automatically, because the backend detects the new file through a watcher and loads it.